**Confirming that client-side resizing matches the API**

A team that shrinks images in its own code may want proof that the Claude API does not shrink them further, since an ordinary resize happens with no notice. Making that case fail provides the check. If a 1568x882 image goes to a model other than Claude 4.7 and later, it costs 1792 visual tokens against a cap of 1568, and the call comes back as a 400 stating a size that would fit. The behavior is switched on per image block with this field:

```json
"transformations": {"oversized_image": "error"}
```